**Version 0.2.101: security dependency bumps**

Version 0.2.101 of the Claude Agent SDK for TypeScript was a security release that raised two dependencies. `@anthropic-ai/sdk` moved to `^0.81.0`, and `@modelcontextprotocol/sdk` moved to `^1.29.0`. The purpose of the bumps was to resolve the advisory GHSA-5474-4w2j-mq4c as well as advisories for hono that reached the SDK transitively, through its dependencies.